Before mounting an open-source project that takes pull requests from the public, read through its `.claude/skills` directory. The same goes for any GitHub repository open to outside contributions that you plan to use with the Claude Managed Agents beta. Skills found there become agent instructions when the session starts, and the platform doesn't review them. Those instructions are more than text on a page, because the session has tools that give them real reach, such as `bash` and `web_fetch`.